# Design note: tool changes in a long-running agent with compaction

**Context.** Our agent runs on the Claude API with claude-mythos-5-2 and compacts on demand (beta header `compact-2026-09-04`), keeping recent turns after the compaction block. The model has preserved thinking, so a prefix check compares earlier thinking blocks with the conversation they came from. An API-written summary passes that check as a replacement for the messages it covers, which lets the thinking in our kept turns stay valid. The agent's tool set changes during a session.

**Decision 1: routine changes go in `messages`.** New instructions and tool changes are appended there. The top-level `system` and `tools` stay fixed, so these changes don't fail the prefix check.

**Decision 2: tool changes cross compaction through the block.** Compaction requests carry the `inline-tools-2026-09-15` beta header, which makes the block record tool changes from summarized `role: "system"` messages in `tool_changes`. We store the block without modification and send the same header whenever the block is included. If the field is absent, the API applies nothing, and we state the changes again.

**Decision 3: top-level edits follow a full compaction.** To alter `system` or `tools`, we first compact everything, leaving no kept turns, and apply the edit on the next request. The API would accept the block after a direct edit, or after a switch to another model that supports on-demand compaction, but kept thinking could be invalidated.

**Failure points.** Acceptance of a block doesn't show that the thinking held. A broken condition surfaces on the first later request that sends the kept thinking. It can also surface on the compaction request, which checks the thinking blocks it carries and can fail after a changed `system` or `tools` or an edited message.